How much of a bedtime-story generator's voice comes from its instructions? To find out, its author wants a baseline run on `claude-sonnet-5-6` with no system prompt, while the published agent stays as it is.

One Python call to Claude Managed Agents (beta) does both. The `agent_with_overrides` form of `agent` changes configuration for a single session: a value for `model` replaces the agent's model object, and `None` for `system` clears the prompt.

```python
session = client.beta.sessions.create(
    agent={
        "type": "agent_with_overrides",
        "id": agent.id,
        "model": {"id": "claude-sonnet-5-6"},
        "system": None,
    },
    environment_id=environment.id,
)
print(session.agent.model.id)
print(session.agent.system)
```

The printed values are the resolved ones that the session runs with. Since the replacement of `model` is total, the agent's `effort` is not carried over and the model's default level applies. On Amazon Bedrock, most samples of this kind need changes.